The UI Toolkit 5-Minute Preflight Runbook is a checklist in the partner-built Zoom plugin, a Claude plugin for planning, building and debugging Zoom integrations. It lives at `skills/ui-toolkit/RUNBOOK.md` inside the plugin's directory in the anthropics/knowledge-work-plugins GitHub repository. The runbook is meant to be used before deep debugging, and it describes its job as catching the most common Zoom UI Toolkit failures quickly. Its checks cover tokens, config, frameworks, CSS, lifecycle and deployment paths.